**`priority` on `SDKUserMessage` (TypeScript Agent SDK)**

`priority` decides when a user message sent during a running turn reaches Claude. On the TypeScript Agent SDK's `SDKUserMessage` it accepts `"now"`, `"next"` or `"later"`. With `'next'`, or with the field omitted, Claude reads the message in the same turn once the tool calls it is running have finished; should the turn end first, the message begins the following turn. With `'later'`, Claude Code keeps the message until the turn is over and then sends it as a new turn.

```typescript
const message: SDKUserMessage = {
  type: "user",
  message: { role: "user", content: "Also check the README" },
  parent_tool_use_id: null,
  priority: "next",
};
```